**Why does the last column of my quote-build row say "not run — feature path"? Did something fail?**

Nothing failed. The Toolpath check column on the internal cost sheet of the quote-build skill, in the Claude for Manufacturing plugin, applies to the CAM path only. The CAM path generates toolpaths in Fusion's Manufacturing workspace and verifies each one by reading its points against the region the operation is meant to cut. In that case the column shows the result for each operation. The feature path instead computes cut time from the features in the geometry estimate and the cutting data, so there is no toolpath to verify, and the column reads *"not run — feature path"*.